The PR review status indicator is an element of the prompt footer in Claude Code, Anthropic's agentic coding tool, added in version 2.1.20. It shows the state of the current branch's pull request (PR) as a colored dot with a clickable link. The states it shows are approved, changes requested, pending and draft. Version 2.1.23 later changed merged pull requests to show a purple status indicator in the footer.